**Sorting an application's features by workload, then by model**

One product may call the Claude API for several kinds of work, and each kind points to a model when cost matters. A trivial check that has to return quickly, such as marking a comment positive or negative, fits `claude-haiku-5-5`; Haiku should be limited to simple, speed-critical tasks of that sort. A production job that processes requests in large numbers, such as document summaries, fits `claude-sonnet-5-6`. Work that matches neither description, which covers most tasks, stays on the default Opus model, `claude-opus-5-6`.